# Design note: verifying UI changes with Claude and the iOS Simulator

The iOS Simulator pane in Claude Code Desktop, in public beta on macOS, puts the running app in Apple's iOS Simulator next to the conversation as a live stream of the device screen. This note describes how that supports checking a change to an iOS app.

**Two parties can use the same view.** Claude installs the app, taps through it, and reads what is on the screen to verify its own changes. You can watch that happen, or tap through the app yourself while Claude continues its task.

**The wording of a request affects when the simulator starts.** A request about seeing the app causes Claude to start a simulator before it begins the work. An example is:

```text
does the new screen look right?
```

**Ask for verification after edits.** Once Claude has fixed a bug or changed a screen, ask it to verify the change.

**Access may need your approval.** On Claude's first use of a given simulator device, the desktop app might prompt you to allow it.

**The session has to run on your Mac.** Claude needs a Claude Desktop session running there, such as a local session, to use the pane. The Mac also needs Xcode with the iOS platform installed, because the desktop app doesn't include Apple's simulator tooling.